**Is there one switch for Claude's fast mode that works everywhere? We have a Messages API service, an agent on Managed Agents, and a Microsoft Foundry deployment.**

No, each of the three is set up differently. Fast mode runs the same Claude model with up to 2.5x higher output tokens per second, at premium pricing.

- **Messages API:** put `speed: "fast"` on the request.
- **Managed Agents:** put `speed: "fast"` on the agent's model object.
- **Microsoft Foundry:** omit `speed` and call a deployment of the fast mode model.

A Messages API call to Claude Opus 5.5 on the Claude API, using the Python SDK:

```python
client = anthropic.Anthropic()

response = client.messages.create(
    model="claude-opus-5-5",
    max_tokens=1024,
    speed="fast",
    messages=[{"role": "user", "content": "Summarize this changelog"}],
)
```

Only select models support fast mode, and the list differs by platform and API.